**Q: One of my MCP servers won't connect, and I'd like my app to show something more useful than "it failed." Does the Claude Agent SDK for TypeScript expose the error?**

It does. Look at the `error` field on `McpServerStatus`, the type that reports the status of an MCP server. Version 0.2.0 of the Claude Agent SDK for TypeScript, dated 2026-01-07, added that field for failed MCP server connections.

On a 0.1.x release the field isn't part of `McpServerStatus`, so upgrade to 0.2.0 or later before relying on it. Related additions followed in version 0.2.21, which gave `McpServerStatus` the `config`, `scope` and `tools` fields and a `disabled` status, and added the `reconnectMcpServer()` method.